**Errored scan with no reason given. How do I get this plugin version rescanned?**

*The Plugins API on Claude Platform returns `status` `errored` and a `null` `reason`. I want a clean `pass`.*

A `null` reason on an `errored` content scan has a specific meaning: a compliance configuration, such as customer-managed encryption keys or zero data retention, prevented the scan. No new scan can run for as long as that configuration is in place.

What you do in the meantime is store a new version. It is not scanned, and it reads:

```
content_scan: null
```

After the configuration is gone, get a new scan, either by uploading the same files as a new version (organization-owned plugins in a `manual` marketplace) or through a retry in claude.ai if one is offered.